**Q: Is the `org:admin` scope enough on its own?**

*My federation rule grants `org:admin`, and it targets a service account I created without choosing any role. Will the Anthropic Terraform provider be able to manage organization resources with that profile?*

Not yet. On the Claude API, a Workload Identity Federation profile manages organization resources only when two conditions both hold. The federation rule must grant the `org:admin` scope, which yours does. The rule must also target a service account whose `organization_role` is `admin`. An account created without that setting has the default role, `developer`, which isn't enough. The `org:admin` rule itself is created in the Claude Console. Even with both conditions met, the profile works within the permissions and constraints that apply to federation.